At year's end, a chief people officer wants to ask teams something more useful about their AI rollout than how often they logged in. Jamf's plan, reported in Anthropic's case study of its Claude Enterprise program, was to close the year by asking each team a simple question: what did you free up, and what did you do with it? The question follows from how Melissa Dunham, Senior Director of Information Technology at Jamf, described the program. "It's a completely different mindset we're trying to cultivate," she said. "It's not just 'go use a new tool.' It's thinking differently about how you work, and what your time is actually for." When the case study was written, the year-end question was still a plan.